**Q: I'm new to this, so bear with me. If my company turns on Anthropic's Enterprise Frontier Safeguards, could someone who works at Anthropic or at our cloud provider read our Claude conversations?**

No. One of the guarantees in Enterprise Frontier Safeguards (EFS) is called "no operator human review." It means that neither Anthropic personnel nor cloud provider personnel access a customer's inputs and outputs. Apart from the customer, who holds the data in its own storage, only automated safety monitoring can access it. That is Anthropic's system for finding patterns of misuse across many requests, and it works on data stored on infrastructure the customer controls.